**Q: Checking my understanding of the single-agent-loop-kit's tool checklist: the tool itself verifies preconditions, and anything that modifies state needs approval?**

Correct on both counts. The tool-shipping checklist in `CONTRIBUTING-skills.md`, a template in anthropics/single-agent-loop-kit, requires preconditions to be checked inside the tool. It also sets a standard for the failure message, which must tell the agent what to do next. Reporting that the check failed is only part of the job. On the second point, the checklist's wording is: "Tools that change something are marked, so they go through approval." The marking is what sends such a tool through the approval step, so it has to be in place before the tool ships.